**Q: Once we're approved for Enterprise Frontier Safeguards, can we pass it along to our customers?**

Only if Anthropic approves that specifically. By default, Enterprise Frontier Safeguards (EFS), which is in beta, is limited to your organization's internal use. The exception is a company that Anthropic has approved to offer EFS to its customers.

So if you apply from Claude Platform, Claude Platform on AWS, or Claude Models on Google Cloud (Anthropic managed), treat being able to use EFS and being allowed to offer it to customers as two different things. Without approval for the second, the internal-use limit stays in force.